# A conversation about a `503` that keeps coming back

Two engineers at a Claude Enterprise organization are using the beta Claude Tag API (`anthropic-beta: experimental-claude-tag-2026-10-21`) to add three repositories to a Claude Tag Bundle, which holds repositories, plugins, credentials and domain entries.

**Marco:** I got a `503`, so nothing was saved. I'll resend it.

**Ines:** Read the repository list first. After a `503` on repositories, part or all of your change might already be there. A plugins change can be stored despite a `503` too.

**Marco:** One of the three is in the list. I still need the other two.

**Ines:** Then retry with exponential backoff, and limit the attempts. Some causes last.

**Marco:** What causes it?

**Ines:** For repositories, GitHub failed or refused Claude's requests, or Anthropic couldn't complete a check. For plugins, Anthropic couldn't read the list or complete a check.

**Marco:** All my retries failed.

**Ines:** Stop retrying and check two things. Because this request is for repositories, look at every GitHub organization in the Bundle and confirm that none blocks Claude's GitHub App. An IP allowlist is one way that happens.

**Marco:** And the second?

**Ines:** Because the request adds something to a Bundle, ask the Anthropic account team whether the organization stores data outside the US. An organization that does gets a `503` whenever it adds a repository or plugin. Adding or updating a credential or domain entry gives it the same result.

**Marco:** Suppose both checks come back clean.

**Ines:** Then the next step is to contact support.